# Questions and Answers on Zoom's Authorization Code Flow

The answers here come from the zoom-oauth skill in the partner-built Zoom plugin (anthropics/knowledge-work-plugins). The authorization code flow is the one in which an app receives a code after user consent and exchanges it for tokens.

**Which URL handles which step?** There are two. `https://zoom.us/oauth/authorize` is for the user's consent, and `https://zoom.us/oauth/token` is for token exchange.

**Where do the PKCE values go?** PKCE stands for Proof Key for Code Exchange. `code_challenge` and `code_challenge_method` are optional parameters of the authorize request, and `code_verifier` is added later to the token request.

**What happens if `code_challenge_method` is left out?** It defaults to plain. The other accepted value is `S256`.

**What is `state` for?** This optional authorize parameter provides CSRF protection and maintains state through the flow.

**What does the exchange look like?**

```bash
POST https://zoom.us/oauth/token?grant_type=authorization_code&code={CODE}&redirect_uri={REDIRECT_URI}

Headers:
Authorization: Basic {Base64(ClientID:ClientSecret)}
```

Zoom returns an `access_token` with `expires_in: 3600` along with a `refresh_token`.

**How does the app continue after the hour ends?** It posts to `https://zoom.us/oauth/token?grant_type=refresh_token&refresh_token={REFRESH_TOKEN}` with the same Basic header. The latest refresh token should always be the one used for the next request.

**Can the app count on a refresh token lasting 90 days?** The skill advises against assuming so. It says the lifetime can vary, that about 90 days is common for some user-based flows, and that the behavior can change. It recommends relying on runtime errors plus a re-authorization fallback. When the refresh token has expired, the user is redirected to the authorization URL to restart the flow.